Multiplying logged tokens by the standard rate gives a developer one figure for her live-trivia game, and the Claude bill gives a larger one. The token logs are accurate. During a demo, a teammate had added an option to the shared request builder and never removed it.

Some Claude API request parameters are price modifiers, billed at a premium over the standard rate. `speed` and `inference_geo` are two of them. Token counts alone do not show that a modifier was set, so a cost profile has to check the request-building code.

She searches every place that constructs a request, including shared helpers and config, for `speed`, `inference_geo` or any other parameter billed at a premium. She then takes the applicable rates from the current Pricing page and reprices the affected requests before ranking the ways to cut spend.